**Catching a broken mount before paying for tokens (Claude Managed Agents)**

Suppose an agent is set up to edit code in a mounted repository, and the mount is misconfigured. No tokens go toward discovering that mistake, because Claude Managed Agents resolves a session's resources at the moment the session (a single run of the agent) is created. Error handling for bad mounts therefore belongs around `sessions.create()`. A successful return should not be read as proof that a container is up, since provisioning the sandbox is not something that session creation does by itself.